**The Overview tab of a Linked billing app**

The **Overview** tab of your OAuth app in the Claude Console has a **Linked customers** list. With Linked billing (Claude Platform OAuth, beta), a customer whose Claude organization is connected appears there alongside a connection ID, which should equal the `connection_id` that you stored from the code exchange. A second check is your User profiles page, where the customer's profile reads **Linked**. That status is visible only to members who hold the Admin role.